Marisol leads a small platform team, and on a bad afternoon she has half a dozen browser tabs open: one for the current outage, one for the on-call rota, another for the cleanup tasks from last week. She already works in Claude and wants to stop hopping between windows.

The incident.io connector addresses this. It appears in the Claude marketplace on claude.com under the tagline "See and manage everything in incident.io." According to its listing, it lets a team manage the full incident.io workspace from one place, without switching tools, and the listing describes it as "Everything your team needs to stay on top of things, without the tab juggling."

To get it, Marisol opens its marketplace page at claude.com/marketplace/plugins/incident-io-connector and chooses the "Add to Claude" option, which opens in a new tab.